**Putting the most recently changed review cases first**

By default, the Claude API's beta List Review Cases endpoint arranges compliance review cases by the time Anthropic sent them, newest at the top, with `id` as the second sort key. To rank them by last change instead, set `order_by` to `updated_at` in place of its default `created_at`. To start from the oldest case, switch `order` from its default `desc` to `asc`. This request shows the latest changes first:

```
GET /v1/compliance/review/cases?order_by=updated_at&order=desc
```